Questions to a homework-tutoring app range from "what is 7 times 8" to multi-step geometry proofs. Its developer, who builds on the Claude API, wrote a keyword filter that guesses which questions deserve careful reasoning and sends those through a different prompt. The filter guesses wrong often, and every new subject needs new keywords.

Adaptive thinking on the Claude API replaces that filter. It is the setting to choose when you want Claude to control when it thinks and how much. The request includes this parameter:

```
thinking: {type: "adaptive"}
```

With it, Claude determines the thinking depth for each request, so the app no longer has to classify questions in advance, and there is no token budget to tune. The developer first confirms that the chosen Claude model supports adaptive thinking, then deletes the keyword list and sends every question with the same setting.